An insurance broker's policy-comparison tool was prototyped against the Claude API, but production workloads at the firm go through Amazon Bedrock. The developer assumes that the model name from the prototype carries over unchanged.

Bedrock uses its own style of identifier for Claude Opus 4.5, so the two configurations hold different strings:

```
Claude API:      claude-opus-4-5-20251101
Amazon Bedrock:  global.anthropic.claude-opus-4-5-20251101-v1:0
```

The Bedrock form adds `global.anthropic.` in front and `-v1:0` at the end. On Bedrock, the model lives on the `bedrock-runtime` endpoint, where it is called with the InvokeModel API or the Converse API.

One more point affects the production plan: Claude Opus 4.5 is deprecated, its retirement date is January 22, 2027, and Claude Opus 5.6 is the recommended replacement.